On a short task, you spot a missing file or tool immediately and supply it. During a long Claude Code task, Claude works for hours with whatever it can reach, and you aren't at the terminal to fill gaps. An unpushed commit, a locally added MCP server, or a browser-based sign-in may turn out to be unavailable if the work runs in a cloud session. So before walking away, write down what Claude will need and confirm where each thing is located. The habit holds for all work delegated to Claude that you won't be watching.